# How to keep your Skilljar certificates when moving to Claude Academy

Anthropic's old course site, anthropic.skilljar.com, closes in early December. These steps carry your certificates into Claude Academy, Anthropic's learning site at academy.claude.com.

1. **Save the original PDFs.** Download any certificate PDFs you want from anthropic.skilljar.com before it closes. After the closure, the old site offers no downloads.

2. **Check which account you mean to move.** Nothing migrates automatically. If you also have an account on the partner training site, anthropic-partners.skilljar.com, it is separate: the two accounts can't be merged, and the closure leaves the partner account untouched.

3. **Import with a matching email.** Sign in to Claude Academy with a Claude account whose email is the one you used on anthropic.skilljar.com. A free account works. Use the "Import your Skilljar progress" banner on Your learning, or the same option in Settings, before the old site closes.

4. **Find your certificates.** After the import, each certificate shows up on Your learning as a completion badge, Academy's record of a completed course, and it keeps its original date.

5. **Save or publish a badge.** Open it on Your learning. Choose Download PDF for a copy, or Add to LinkedIn to place it on your profile. Support doesn't need to be involved, because every badge you have earned is already listed there.

6. **Share proof.** Each badge comes with a public verification link that you can post anywhere. Whoever opens the link can confirm that the badge is genuine.